The fix for `` `tool_result` blocks must come before other content `` in a Claude Messages API `user` message ordered text first, late result second, is to put the `tool_result` blocks first and let the text follow. A late result is a `tool_result` for an async call that already had a running result. This `content` fails:

```json
[
  {"type": "text", "text": "The render is ready."},
  {"type": "tool_result", "tool_use_id": "toolu_render_1", "status": "completed", "content": "Rendered 120 frames."}
]
```

The reordered version clears the error:

```json
[
  {"type": "tool_result", "tool_use_id": "toolu_render_1", "status": "completed", "content": "Rendered 120 frames."},
  {"type": "text", "text": "The render is ready."}
]
```